**I saw `dangerouslyDisableSandbox` in a tool input. I thought nothing could leave the sandbox?**

I enabled sandboxing in the Python Agent SDK and believed that made it airtight. Where did this field come from?

**Answer:** It comes from `allowUnsandboxedCommands`, a key of `SandboxSettings` whose default is `True`. While it is `True`, the model is allowed to request that a command run outside the sandbox, and it makes that request by setting `dangerouslyDisableSandbox` in the tool input. The request then falls back to the permissions system. If you don't want to allow such requests, set the key to `False`:

```python
from claude_agent_sdk import ClaudeAgentOptions

options = ClaudeAgentOptions(
    sandbox={
        "enabled": True,
        "allowUnsandboxedCommands": False,
    }
)
```

Commands listed in `excludedCommands` are a different route out, since they run unsandboxed automatically without model involvement.